Where should customer requests run if your staff already use Claude in a company organization? Not in that one, when you offer Enterprise Frontier Safeguards (EFS) to your own customers. All of them are served from somewhere apart, which promptable and non-promptable offerings may occupy together. On Amazon Bedrock that place is a separate account, and on Claude Models on Google Cloud (Google managed) it is a separate project. Outside those cases it is an external organization.